**Storage-named failures when updating a Workspace**

Code that changes a Workspace's storage settings on the Claude API can sort the storage-named 400 errors by spelling. Six begin with `storage_`: `storage_attach_limit_reached`, `storage_capacity_reached`, `storage_not_attachable`, `storage_profile_mismatch`, `storage_profile_still_required` and `storage_verification_failed`. Four more carry the word elsewhere: `transcripts_storage_required`, `invalid_storage_arn`, `human_review_on_with_external_storage` and `external_storage_not_available`. All ten come with HTTP status 400, in `error.details.error_code`, from the beta Update Workspace endpoint.